Tomás works rotating shifts as a hospital porter and has dropped out of two evening classes because he couldn't keep to their schedules. He wants to learn to use Claude, Anthropic's AI assistant, but worries about falling behind again. His sister, who has a free Saturday, would rather get through everything at once.

Claude 101 on Claude Academy suits them both because it is self-paced. His sister can finish the course in one sitting. Tomás can take his time, following the rhythm that the course itself suggests: let an idea sink in, try it on his own work, ask Claude about it, and move on when he feels ready. Asking Claude right on the lesson page requires being signed in.